A hobbyist deploys one of Anthropic's example apps to Cloudflare's container service. The deployment goes through, yet the app turns away every job it is offered, and he suspects a bug.

The refusal is intended. He is running `cloudflare-containers/`, one of the self-hosted sandboxes examples for Claude Managed Agents, Anthropic's hosted runtime for stateful, tool-using agents, in the anthropics/claude-quickstarts repository. On Daytona, Modal and Vercel, the sandbox gets a per-session secret and no longer holds the environment key, which is minted in the Console. The `cloudflare-containers/` example still has to pass that key into the container, so it refuses all work until this is set:

```
ALLOW_ENVIRONMENT_KEY_IN_SANDBOX
```

Setting it means accepting that the container holds the environment key. The README in `cloudflare-containers/` says when that trade is acceptable, so he should read it before turning the setting on.